Before a demand letter is written, counsel needs to settle who the parties are, what happened, what the claim rests on, where leverage lies, what the fallback is if no deal is reached (the BATNA), and which privilege filters apply. In Anthropic's claude-for-legal repository on GitHub, that groundwork ends up in a structured `intake.md` that the demand-draft skill takes as input. The litigation-legal plugin's `/demand-intake` skill is what gathers the context and creates the file.